**Unintended actions caused by on-screen content**

Content displayed on a member's screen could lead Claude to do something that wasn't intended, Anthropic warns Team and Enterprise organizations. The same warning, published November 20, 2026, states: "There's no sandbox between Claude and a member's apps". Both cautions concern the beta feature in which Claude captures the screen and acts in approved apps through Claude Desktop, which is named computer use.